**A scheduled task's model left on Default in Claude Desktop**

**Default** is a model choice for a local scheduled task in Claude Desktop. With the organization default model override on (**Always start with the default model and effort level**), a task left on **Default** starts on the managed settings `model` value when it runs on schedule or from **Run now**. Two exceptions apply: if that model isn't available to the user, or if Claude Desktop is older than v5.9827.0, the task starts on the organization default model, if the user can select it.